**Workspace rate limits in Terraform: can I get only the web search ones?**

Yes. The `anthropic_workspace_rate_limits` data source in the Anthropic Terraform provider has an optional String argument, `group_type`, that filters the results by rate-limit group type. A rate-limit group is the thing a set of limits applies to, such as an API or a family of models. Six values are accepted: "batch", "files", "model_group", "skills", "token_count" and "web_search". For the Messages API web search tool, pass the last of these:

```hcl
variable "workspace_id" {
  type = string
}

data "anthropic_workspace_rate_limits" "search" {
  workspace_id = var.workspace_id
  group_type   = "web_search"
}
```

Swapping in "model_group" narrows the results to families of models instead.